**Checking that an MCP client can see the server's tools**

A printed list of tool definitions, with names, descriptions and input schemas, verifies that an MCP client is reaching its MCP server. The Python project of the Claude Academy course "Claude with Amazon Bedrock" produces this list through a small test harness placed at the end of the client file. Executing `mcp_client.py` itself with `uv` starts the harness:

```bash
uv run mcp_client.py
```